Code Review, Claude Security (beta), and skill and plugin security scanning are all unavailable once a Claude Enterprise organization uses customer-managed encryption keys (CMEK). Code Review doesn't run on pull requests. Claude Security stays off whatever the organization's settings say. The scanning setting can't be turned on, which means that skills and plugins are installed without a scan.